Aisha is working through Claude Academy's "AI Fluency for Builders" course, and her clinic app already runs. Her habit is to nudge the interface with one small request after another, without ever writing down the design she is aiming for.

The exercise in Lesson 7, "Discernment for user experience", replaces that habit. It is called the Clinic Wait Time Project, Part 3, and it starts with a written design spec for the clinic app. The spec covers three areas: user flows, information hierarchy and interaction patterns. Aisha then rebuilds the app with AI against that spec. The order matters for the rest of the exercise, which has her critique the rebuilt app and run a quick accessibility audit on it.